**Q: Tool definitions aren't messages, so tweaking a tool's schema halfway through a chat with Claude Sonnet 5.6 can't count as changing history, right?**

It does count. On Claude Sonnet 5.6, changing a tool's schema in a running conversation is treated as an edit to earlier turns, and such edits return errors by default. That holds even for a required fix like removing nonstandard schema keywords.

When the change can't be avoided, send the `thinking-binding-controls-2026-08-01` beta header and keep this setting until the conversation ends:

```json
"thinking": {
  "type": "adaptive",
  "block_binding": { "prefix_mismatch_behavior": "drop_block" }
}
```

The API then drops the failing thinking blocks and lists them in the response's top-level `input_transformations` array. Use it only as a stopgap, since dropping blocks can raise output tokens.